`auto` is a permission policy type in Claude Managed Agents, and it has three outcomes. It sits beside two other types, `always_allow` and `always_ask`. Permission policies support per-tool config, which means that the configuration is available at the level of an individual tool. On events, the related fields are named `evaluated_permission` and `evaluation`.